**How much stuff will I have to gather or cut out for one of these lessons?**

Usually little. The `k12-lesson-plan-creation` skill in anthropics/k12-teacher-skills keeps lessons light on materials. The default kit is what every classroom has (board, projector, paper) plus the pages the lesson ships. A separate printable or manipulative earns its place only when the activity genuinely needs it, and the skill notes that the same thinking work on the worksheet usually serves. When a printable such as cards, mats or a template does earn its place, it ships with the package in the form that serves it best. Equipment that a classroom already owns is simply listed.